The SDK's standard Messages method is the call to use for a Claude Opus 5.6 request that uses no beta feature. This matters in migrations from Claude Opus 4.5 or Claude Opus 4.1, where cleanup removes beta headers such as `interleaved-thinking-2025-05-14` and replaces `fine-grained-tool-streaming-2025-05-14` with `eager_input_streaming: true` on user-defined tools. In Python, a Messages call looks like this:

```python
response = client.messages.create(...)
```

The recommendation covers only requests that have no beta feature left.